Can the Compliance Access Key a team already holds also pull a plugin list from a Claude Enterprise organization? It can, provided the Compliance API is on and the key has the scope used for organization metadata (names, types, roles, groups) and effective settings. Under those conditions the Plugins API accepts it on all reads and no second key is required. Uploading, deleting or validating a marketplace would still need a different scope. The scope that makes these reads possible is `read:compliance_org_data`.